Having renamed its product, a gardening-advice platform wants a newly named encryption key for its retained Claude data. The engineer's draft has two lines: make the new key, then disable the old one right away.

Only the first line fits. The platform serves nurseries through Claude Models on Google Cloud (Google managed) with Enterprise Frontier Safeguards (EFS), which is in beta (Preview on Google Cloud). To replace an EFS key, the engineer creates another key and saves it the same way a new bucket is saved, signed in as an admin.

The second line has to go. The replaced key must stay working until it expires, because Anthropic needs it for data already stored. Availability matters for the key in use as well: if it becomes unavailable, requests to any Claude model from end customers who use it can be refused within about an hour, until it works again.